The term administrator, within Claude Platform OAuth (beta), covers more than the Admin role. It means a member of a Claude organization who has the Admin role or the Billing role. A Claude organization is an organization account with Anthropic. This meaning is limited to Claude Platform OAuth, as are the meanings of its other defined terms.